If a platform client in the Anthropic C# SDK (anthropics/anthropic-sdk-csharp) can't resolve its credentials, workspace or region, the fault is a configuration problem on the client side, and the caller gets a message that is meant to be actionable. Some groups of failures warrant a dedicated, feature-specific subclass, as with `WorkloadIdentityException`. Client-side configuration problems like these, though, are reported with the SDK's plain base type, `AnthropicException`.